Claude has announced that a binder design run is finished, and a postdoc wants assurance that the tables match what really ran before she reads them. Step 5 of Route A in Anthropic's Binder Gauntlet guide supplies a self-check prompt, taking about 5 minutes, to paste at that moment:

```
Before I read the panel: re-open designs.csv, report.md and dossier.md and check them against
what actually ran. For each design confirm the model file exists and the sequence in it matches
the row. List any number in report.md or dossier.md that you did not compute in this session,
and anything the dossier's "not checked" section is missing. Then tell me the three designs you
are least sure about and why.
```

The prompt targets missing model files, mismatched sequences, numbers not computed in the session and gaps in the validation dossier's "not checked" list. It also has Claude name its three least certain designs, with reasons.